# Porting a self-hosted worker from AWS to Google Cloud: what carries over

Suppose a Go `EnvironmentWorker` already serves a self-hosted Claude Managed Agents (beta) environment on Claude Platform on AWS. A self-hosted environment (`config.type: "self_hosted"`) runs tools on your infrastructure, and the worker is the process that claims and executes that work. A second rollout now targets Claude Models on Google Cloud (Anthropic managed). Both platforms support self-hosting, yet little of the worker transfers.

**The worker code does not carry over.** The Go helper does not support the Google Cloud platform. Switching to the Python or TypeScript helper, or to `ant beta:worker`, does not help, because none of the pre-built workers supports it. The replacement is a worker that you write, calling the Environments Work endpoints directly.

**Authentication changes.** On AWS the worker signs in with AWS IAM (SigV4) or an AWS-Console-generated API key. On Google Cloud it presents Google Cloud credentials. One rule is shared: an environment key generated in the Console works on neither platform.

**Access has to be planned per project.** The new worker needs `roles/claude.user` on the project. `roles/claude.admin` is also accepted, at the cost of added organization-level access. The worker's role extends to all workspaces in the project. When several teams need separate access, give each team its own project, which also gives it its own Anthropic organization.

**The memory limit stays.** Self-hosted sessions on Google Cloud do not support memory stores, just as self-hosted sessions on AWS cannot attach them. An agent that needs a memory store on either platform runs in a `cloud` environment.